Promptless lists 19 tools on its Claude marketplace page. Six have names about documentation files and collections, such as `read_documentation_file`; four have names about suggestions, such as `get_suggestion_diff`; and six have names about tasks, such as `submit_documentation_task`. The `request_changes` tool adds one more. Two further tools, `connect_integration` and `get_account_status`, complete the total of 19 for the plugin.